**Update Project Tags endpoint (Claude Admin API)**

Update Project Tags is the Claude Admin API method at `POST /v1/organizations/apps/projects/{claude_project_id}/tags`. It sets or removes tags on one project. A tag is a value stored under a tag key, and the endpoint merges the submitted changes into the tags that the project already has. Any tag key left out of the request keeps its current value. The Admin API for project tags is in beta for eligible Claude Enterprise organizations, and not every project can have tags.